**Re-explaining the rubric every quarter**

Four times a year, Greta reviews rival banking apps for her product team. Each round begins the same way: she digs out her scoring rubric, attaches it again and rebuilds the context she had last time.

Since her teardowns recur, a project in Claude Cowork suits her. She already keeps competitor screenshots, help-center PDFs, her own current screens and the heuristic rubric in one working folder on her machine, which Claude reads from and writes to after she grants access in the Claude desktop app. Greta creates a project from that folder. The rubric and memory then stay attached, so they are in place when the next teardown comes around. Creating a project is the recommended step for anyone who does competitive teardowns regularly.